Jeff Reihl was Executive Vice President & Chief Technology Officer at LexisNexis Legal & Professional when Anthropic quoted him in its August 23, 2023 announcement of Claude 2 on Amazon Bedrock. He said it is important "to work with partners that deliver data security and provide best-in-class training of large language models." He added: "Legal use cases also require high-quality technical analysis, long context windows for processing detailed documents, and fast outputs. That's why we've chosen Claude 2 on Amazon Bedrock as an important part of our AI strategy."